In the ELA teacher plan of the `k12-lesson-differentiation` skill, the Tier Design table is followed by one `callout` block in note style. That callout is a misconception or common-error watch: it gives the error pattern and a teacher prompt, in at most 2 sentences for each tier that needs one. A second note-style `callout` is added only for grades K–5, and only where applicable, to carry the foundational literacy flag, a warning about students who cannot read the text aloud fluently.